`Attachment` describes an artifact shown in a hillclimb eval report, as defined by state schema v2 in the claude-api skill's eval tooling.

```ts
{
  kind?: "image" | "svg" | "html" | "pdf" | "json" | "text" | "code"
       | "file" | "url",
  ref:  string,
  alt?: string,
}
```

Only `ref`, which points to the artifact, has to be present. `kind` takes one of the nine values listed, and when it is omitted it is inferred from `ref`. `alt` is an optional string.